Describing a project to Claude and having Claude both write the code and flash it onto a device was the idea behind one activity at Code w/ Claude 2026. The device was an M5Stack Cardputer, connected to a laptop with a USB-C cable, and the tool that participants used was Claude Code. This activity belonged to the event's Makers Station and was called "Build with Claude."